**Registering a tunneled server without touching the OAuth tunnel option**

In the ordinary case, putting an MCP server from a Claude Enterprise MCP tunnel into claude.ai leaves **Tunnel OAuth configuration** switched off. What the Owner does supply is the URL, a name (checked or typed in) and the authentication settings, followed by a click on **Add**. A type may be requested along the way, and the answer is **Web**. All of this sits behind the custom connector option, reached through **Add** or **Add connector** on **Organization settings > Connectors**.